**Q: If I describe a new practice to the privacy-legal policy-monitor skill, what does it look for in my description?**

Passing a description puts the policy-monitor skill (privacy-legal plugin, anthropics/claude-for-legal) in direct query mode:

```
/privacy-legal:policy-monitor "We want to start using behavioral data to personalize onboarding emails"
```

The skill then tells Claude to extract six things: what data is being collected or processed, the purpose, who else is involved (vendors, partners, third parties), who the data subjects are, whether there is any automated decision-making, and whether any new disclosure to data subjects is required. After that parsing step, the proposed practice is checked against the current privacy policy. A description that already answers those points gives the skill what it is looking for.